`encoder.py:203` is the site of a recursive `dump_sections` call in the Python library toml 0.10.2. During the first dogfood run of anthropics/code-migration-kit-with-claude-code, the skeptic round 1 inventory audit found that this call passes raw list elements. Its conclusion was that the TypeScript translation needs two things at that site: a cast and a `TODO(port)` marker.